**Noise floor next to the hoped-for change**

The noise floor of an eval is the level of score variation that appears without any real change to the app. For a Claude-powered app, take it from the pilot, the initial run on a handful of inputs or on the whole set when that is cheap. Place that figure beside the size of the change you hope to see, for example from a rewritten prompt. Make the comparison before paying for the full run.